**Q: I've been reading through the claude-for-manufacturing plugin, and I got the impression that the supplier-caused flag is the one place where work crosses from one area to another. Is that right?**

Yes. The supplier-caused flag contract, which passes a finding from the `root-cause-capa` skill to the `supplier-quote-request` skill, describes itself as "the only cross-area handoff in the plugin", and it gives that as the reason its schema is defined explicitly. Anthropic's contract calls the handoff the plugin's cross-area proof point: a quality finding automatically starts a sourcing action. According to the contract, this essentially never happens today, because quality and purchasing live in different systems and different departments.